`commonroom_query_analytics` has two call shapes, according to the Common Room roi-attribution skill. Per-rep counts name the metric directly and use no `repMetrics` or `sepDestinations` filters:

```
metrics: ["recordsAddedToSep"]
```

Action counts and rows use one of the following, along with `filters.repMetrics` and optionally `sepDestinations`:

```
metrics: ["actions"]
metrics: ["records"]
```

A call that mixes the two shapes fails with the error "applies only to repAction metrics".